**Where does team membership show up in a Claude Enterprise hook request?**

Suppose the verdict server for Inference hooks (a Claude Enterprise feature in which Anthropic asks your HTTPS service to allow or deny requests) should apply one rule to people in Finance. Membership arrives as an array of objects with one group `name` each, no matter whether an administrator made the group in claude.ai or your identity provider provisioned it. Someone without any group produces `[]`, while unknown membership comes through as null or a missing field. The array to read is `actor.groups`.